Every morning, a data engineer at an online bookshop runs a job that pulls yesterday's search query rows from Google. The results arrive in pages, and she wants a plan that can be repeated each day, with a cap on the number of calls and clear limits on retries and duplicate rows.

For that job, the GSC (Search Console) Optimizer - Automations.app plugin in the Claude marketplace includes gsc-api-bounded-pagination. The listing says this skill plans a reproducible daily Search Analytics extraction. The plan uses `rowLimit`/`startRow` pagination to move through the results, and it includes a request budget along with retry and deduplication boundaries. Paginated query results are one of the uses that the listing names, which is her case. She adds the plugin, which bundles 12 Google Search Console skills, to Claude and turns to this skill to plan her daily extraction.